**The tool search tool is executed by Anthropic**

The tool search tool is a server-side tool in the Claude API, supported on Claude 4.5 and later models, that lets Claude look through a tool catalog and load definitions on demand. Anthropic's servers perform each search. The response reports Claude's search request as a `server_tool_use` block:

```json
{
  "type": "server_tool_use",
  "id": "srvtoolu_01ABC123",
  "name": "tool_search_tool_regex",
  "input": { "pattern": "weather", "limit": 10 }
}
```

Nothing here is left for the application to execute. A `tool_result` must never be sent for the `srvtoolu_...` ID.